Aisha, a freelance developer, has to tell a real estate client what each run of their listing agent costs. Multiplying total tokens by one rate gave her a number she didn't trust.

The Claude Cookbook's latency optimization notebook estimates the cost of a Claude API call or task from four token counts. It multiplies each by the model's rate per million tokens, sums them, divides by 1,000,000, and doubles the result if fast mode (a beta, Opus 5.5 only among the 5.5 models it compares) was used. In Python, with Claude Opus 5.5 list prices of October 16, 2026:

```python
price = {"input_tokens": 4.00, "cache_write": 5.00,
         "cache_read": 0.20, "output_tokens": 20.00}
usd = sum(tokens[kind] * rate for kind, rate in price.items()) / 1e6
usd *= 2.0 if fast else 1
```

A task with 20,000 input, 10,000 cache write, 100,000 cache read and 2,000 output tokens comes to $0.19, or $0.38 in fast mode.